**Questions and answers: authority at the top of the MCP project**

These answers describe the Model Context Protocol (MCP) contributor ladder as accepted in SEP-2148, created on 2026-01-15.

*Who has final decision authority?*
Core Maintainers have it. They provide technical leadership and protocol stewardship, and they participate in governance.

*How does someone become a Core Maintainer?*
The role is by invitation, following sustained contribution as a Maintainer. A Maintainer is an area steward who has merge rights and takes part in releases.

*Is there a role above Core Maintainer?*
Yes. The Lead Maintainer is the ultimate project authority. This role holds all Core Maintainer privileges and adds two more: veto authority and the power to appoint Core Maintainers.

*Can a long-serving Core Maintainer earn the Lead Maintainer role through more contribution time?*
The ladder lists no contribution period for it. Lead Maintainer is reserved for project founders and passes by succession only.

*Do Core Maintainers decide everything themselves?*
No. Their bandwidth is limited, so authority is delegated to Maintainers and to the Leads of Working Groups and Interest Groups. Clear scope definitions for that delegation are what allow the project to scale.

*Is participation limited to people at Anthropic?*
It is not. Multiple organizations contribute to MCP, and SEP-2148 states that the project needs mechanisms to prevent organizational capture while welcoming participation from outside Anthropic.